Seven IAM roles named `anthropic-efs-<RoleDigest>-<ending>` give Anthropic access to a customer's Amazon S3 bucket in customer-owned storage, a feature of Enterprise Frontier Safeguards (EFS, in beta) that keeps a workspace's Sealed Safety Data in the customer's own cloud account. `RoleDigest` stands for a 20-character value that is specific to one setup. The ending identifies the single kind of work that the role allows: `ingest`, `read`, `maintenance`, `media-erasure`, `verify`, `transcripts`, or `review`.